**Controlling what the built-in browser remembers in Claude Desktop**

Whether cookies survive after you quit Claude Desktop is a choice made inside the Code tab's Browser pane: open its **⋯** menu and use **Keep cookies**. One exception applies to SSH sessions, which lose their cookies no matter which option is picked. To wipe the Browser's saved data, the same menu offers a separate command named **Clear browsing data**.